**`test_skill` in the Claude Cookbook custom skills tutorial**

`test_skill` is a Python helper in the Claude Cookbook custom skills tutorial (October 15, 2025) that sends a prompt to Claude with an uploaded custom skill attached, using `claude-sonnet-5-5` by default. For the Financial Ratio Analyzer skill, the prompt holds a sample income statement, balance sheet and market data, and asks for key ratios and analysis. The tutorial then walks through `response.content` and prints only the blocks whose type is `"text"`.

```python
response = test_skill(client, financial_skill_id, test_prompt)
for content in response.content:
    if content.type == "text":
        print(content.text)
```